**If I edit one agent file, do I have to reapply everything that uses it?**

*My deployment uses a reviewer agent, which uses a skill. Three separate runs?*

One run covers it. `ant apply`, the `ant` CLI command (version 1.30.0 or later) that syncs Claude API resources with files, lets files reference each other by relative path. Agent and skill references get pinned to whichever version the command just applied, so changing `reviewer.md` or the skill updates every dependent in that same run. Paths also work nested in an object, and sibling keys survive. In this deployment frontmatter, `access` is preserved:

```yaml
agent: ../agents/reviewer.md
environment_id: ../environments/cloud.yaml
resources:
  - path: ../memory_stores/review-notes.yaml
    access: read_write
```